An operations lead at a public health department is about to email a colleague to ask what kinds of Claude seats her newly created group can work with. She owns the organization and wants the complete list before she plans for her staff.

The answer is already in the Claude for Government organization setup wizard. Its second step, **Seat tiers**, lists every seat tier available to her organization. While setup is incomplete, she opens the wizard by clicking **Resume setup** in the banner in the organization admin portal, then moves from Welcome to Seat tiers and reads the list. Seeing the tiers is separate from having seats: seats are allocated outside the wizard, and the next step, Seats & credits, is a status display rather than a form.